**Q: How far back can I look at usage on the Claude for Government Analytics page, and which numbers does the time picker change?**

You choose a time window from **24 hours** to **90 days**, and it applies to everything below the **Usage** divider. The figures there are requests, input tokens, and output tokens. Estimated spend joins them only in the **Self-managed tiers** view, so you won't find it under **Anthropic-managed tiers**.

The **Active users** section works differently, since it uses fixed daily, weekly, and monthly periods. For days more than 90 days back, use the **Breakdown** tab, which is in beta and accepts a range of up to 31 days at a time.